Claude Code Action's documentation lists operations under "What Claude Cannot Do," such as approving pull requests, and says the action gives Claude no tools for them. It adds a caveat about auto mode, which is the default: a tool call outside the user's allow rules can still run if the safety review passes it. Users who want a strict list of allowed tools use this flag:

```
--permission-mode acceptEdits
```